An analyst at a retail chain on Claude Enterprise notices that her admin has turned on automatic model choice. She asks two things: what does the choice depend on, and is she stuck with the result if her chat changes direction halfway through?

The feature is Auto, a model router announced in beta on December 14, 2026 for eligible Claude Enterprise organizations. With Auto selected in the model picker, the router chooses Claude Haiku 5.5, Claude Sonnet 5.5, or Claude Opus 5.5, along with an effort level. It bases that choice on the first message of each new chat, so her opening message is what counts.

She is not locked in. Members can still switch models at any time, so if a short question grows into a larger analysis, she can change the model herself.